Zoom OAuth errors 4700, 4702/4704, 4706 and 4717 appear among the common error codes in the zoom-oauth skill of the partner-built Zoom plugin (anthropics/knowledge-work-plugins). Error 4700 reads "Token cannot be empty", and the fix is to check that the Authorization header has a valid token. Errors 4702 and 4704 read "Invalid client" and call for verifying the Client ID and Client Secret. Error 4706, "Client ID or secret missing", is solved by adding credentials to the header or request params. Error 4717, "App has been disabled", means contacting Zoom support.